**Deleting from the command line leaves the session in place**

A backend developer tidies up old Claude Code background sessions with `claude rm`. One session refuses to go, its directory is untouched, and his cleanup script never ran. The directory was made by his `WorktreeCreate` hook and still contains files.

For a background-session delete, the `WorktreeRemove` hook runs for a worktree that still contains files only when he confirms the delete in agent view. For such a worktree, `claude rm` keeps both the session and the worktree. He opens agent view, deletes the session there and confirms, and the hook runs.

One more check comes first on this route. Claude Code verifies the stored worktree path before running the hook, and it refuses a path that is a symlink or that passes through a symlink below the repository root.